**It's a small tweak to an Agent Skill. Can I rerun just the one affected test and promote it? And when do we update versus retire?**

Run all of it. A new version of an Agent Skill should be promoted only once the full evaluation suite passes.

On the second question, there are two triggers for each choice. Update a Skill when the workflow it supports changes or when its evaluation scores decline. Deprecate it when evaluations fail consistently or when the workflow itself has been retired. A drop in scores therefore calls for a revision, while repeated failure calls for removal.